**Trying third-party inference on one device before a rollout**

An administrator who wants to evaluate or pilot Claude Desktop on third-party (3P), or whose organization has no MDM, can enter the third-party inference settings on one computer in the app itself. A configuration proven this way then goes out to the fleet through whichever delivery model the organization picked, and those who deliver it by MDM can export it as the profile they push to devices. This way of configuring one device in the app is called single-machine setup.